Ask Aya is an AI support tool created by the National Domestic Workers Alliance (NDWA), the organization representing nannies, house cleaners, and home care workers. It is built on Claude, and the workers it serves govern it. NDWA made it to bring decades of organizing and rights knowledge to domestic workers at the moment they need it.